The developer of a language-tutoring chat app wrote a small cleanup step: before each new request, it rewrites old messages in the conversation to fix typos and shorten long answers. The app runs on Claude Opus 5.6 (`claude-opus-5-6`) and returns the model's thinking blocks, the parts of a response that hold its reasoning, along with the history. First messages succeed, but later requests in a lesson sometimes fail with a 400 error.

The cleanup step is the likely cause. With Claude Opus 5.6, editing earlier turns can return a 400 error when thinking blocks are sent back to the API. Adaptive thinking is always on for this model. Anthropic explains the behavior under the name "preserved thinking", and the developer should read that explanation before deciding how the app handles old turns:

https://platform.claude.com/docs/en/build-with-claude/preserved-thinking